**An engineer who can read tunnel details and nothing more**

An engineer opens an MCP tunnel in the Claude Console, reads its details, and finds that retiring the tunnel is not allowed. That read-only experience matches the developer role. Archiving, like tunnel creation, token rotation and certificate management, has to be done by a person who holds the admin role in the organization. MCP tunnels on Claude Platform are in research preview.